**Q: Is there a quicker way to create the Entra app for Claude Desktop's local Microsoft 365 connector than clicking through the portal?**

Yes, one command registers it. For Claude Desktop on 3P, the Enterprise Admin Console shows the command, and so does the in-app configuration window in Claude Desktop 20.24353.0 or later.

Start the connector's entry by adding a server and choosing **Microsoft 365** under **Built-in servers**. Set **Tenant ID**, **Access**, and **Azure cloud**. Under **Client ID**, open **Create the Microsoft Entra app with a command**, and run that command in Azure Cloud Shell (Bash) as a Microsoft Entra administrator. The Conditional Access policy against device-code phishing is a separate step that you still need to apply.